The FHIR Developer agent skill for Claude Code is designed for healthcare software developers and integrators. It targets three needs: building FHIR-compliant REST APIs, converting healthcare data to FHIR format, and implementing clinical data validation. In each case the aim is to do the work without writing code from scratch. The skill's knowledge covers HL7 FHIR R4, a standard for healthcare data exchange.